**Runbook: checking whether a Claude Developer API key has leaked**

**Trigger.** Someone suspects that a Developer API key is being used outside the team's applications, and the OpenTelemetry dashboard for the Claude API looks normal.

**Why the dashboard can't settle it.** The dashboard is built from spans, the records of individual steps such as a model request, and spans are an incomplete account of usage. A caller can leave a request's spans out by turning off the sampled flag in its `traceparent` header, so someone holding the key could send requests that never appear there. Span delivery is also best effort, which means legitimate requests can be missing as well.

**Steps.**

1. Query the Usage and Cost Analytics API. It also counts requests that produced no spans.
2. Group the results by `api_key_id` so that each Developer API key's usage stands alone.
3. Allow for the delay. Requests are typically counted within 4 hours, so very recent activity may not show yet.
4. Compare each key's usage with what its owning application is expected to send.

**If you compare against span totals.** The span side can be too high as well as too low. A span can arrive more than once, for example after a retried delivery. Find out whether the observability platform removes duplicates. If it doesn't, count each span a single time using its trace ID together with its span ID.

**Reading a gap.** Usage that appears in the Usage and Cost Analytics API but not in spans doesn't prove a leak, since undelivered spans and unsampled requests from your own code leave the same gap.